**Q: We reach `claude-opus-4-7` through Amazon Bedrock. Since upgrading self-hosted Claude Managed Agents from 0.16.0, requests asking for 128,000 output tokens get throttled. Can I lower that?**

You can. Under `models.settings`, set `max_tokens: 64000` for that model.

The advice covers upgrades from 0.16.0 or earlier where `claude-opus-4-6` or `claude-opus-4-7` is served through Amazon Bedrock or a model gateway. It's conditional: apply it when requests for 128,000 output tokens are being refused or throttled there, which matches what you're seeing. If you also use `claude-opus-4-6` on that path and hit the same problem, give it the same value.